Which columns can a sports statistics chatbot's review table fill from one of Anthropic's flagged cases? The developer hopes to group rows by workspace and by the policy area involved.

A Safety Case from the Safety Cases API, a beta part of the Compliance API, has both. Besides `type` and `id`, it carries `organization_id`, `workspace_id`, `status`, `created_at`, `updated_at`, `policy_categories`, `enforcement_action` and `transcripts`, which lists the flagged messages. Part of a sample:

```json
{
  "workspace_id": "wrkspc_01AbCdEfGhJkLmNpQrStUvWx",
  "policy_categories": ["cyber"],
  "enforcement_action": null
}
```

Grouping uses `workspace_id` and the `policy_categories` array, and `enforcement_action` needs to allow `null`. The schema should stay loose, because Anthropic can add fields, `policy_categories` values, `enforcement_action` types and close reasons. A parser that meets an unknown one accepts it.